**Q: I generated forty test prompts and a rubric for our Claude-powered app, and they look reasonable to me. Can I just run them and hand the product owner a score?**

You can, but expect the score to be ignored. An eval (a set of input examples, a way to run the app on each, and a way to grade each output) needs two sign-offs from the person who will rely on it. The first covers the inputs: do they agree these are the cases they care about? The second covers the grading method: do they agree it measures the right thing? Plausible-looking inputs and a sensible-looking rubric that skipped this review give you an eval nobody trusts. Show the product owner both, get their approval on each, and then run it.